# How Claude Code picks an inference profile on Amazon Bedrock

When Claude Code uses the Amazon Bedrock Invoke API, it turns each of its built-in default models into a cross-region inference profile ID. Such an ID begins with a prefix, as in `us.anthropic.claude-opus-5-6`, and Claude Code derives the prefix it prefers from the resolved AWS region:

| Resolved region | Preferred prefix |
| :- | :- |
| `us-gov-*` (AWS GovCloud) | `us-gov.` |
| `us-*` | `us.` |
| `eu-*` | `eu.` |
| `ap-*` | `apac.` |
| Any other region | `global.` |

The environment variable `ANTHROPIC_BEDROCK_REGION_PREFIX` replaces the derived choice with the prefix to try first. It accepts `us`, `eu`, `apac`, `jp`, `au` and `global`. An invalid value sends Claude Code back to the region-derived prefix. AWS GovCloud regions disregard the variable altogether and always get `us-gov.`, because no other prefix routes within the GovCloud partition.

Whichever way it is chosen, the prefix is a preference and guarantees nothing. What happens next depends on profile discovery, meaning whether Claude Code can list the inference profiles in the account.

With discovery, each model is resolved in three steps. Claude Code first takes the profile that carries the preferred prefix. A model with no profile under that prefix gets any matching profile. A model with no matching profile at all gets the built-in model ID with the preferred prefix, applied without an availability check at that step. The startup model checks, which test whether the account can use the models Claude Code plans to run, still cover the session's default models.

Without discovery, Claude Code applies the prefix unchecked. An account that has no inference profiles enabled under that prefix then sees its requests fail with a 400 error.